Halfway through fetching a permit PDF from a city website, the connection drops. On another run, an operator at the construction company stops the transfer by hand. Farida, who wrote the browser executor that Claude drives, needs to report both outcomes.

One state change in the Claude Messages API handles both. A `download_failed` entry reports a file download that failed or was cancelled during the call. It belongs in the `state_changes` array of the `browser_state` block, inside the `tool_result` that answers the browser toolset member call. The entry has the download's `download_id`, its `url`, and an optional `error` string of up to 4096 characters that gives the failure or cancellation detail when known. If Farida's executor has no detail, she leaves `error` out.

```json
{
  "type": "download_failed",
  "download_id": "dl-permit-3",
  "url": "https://example.com/permit.pdf",
  "error": "Cancelled by operator"
}
```